**Design Note: Treating `anthropic` Python SDK 1.x and 2.x as Two Work Items**

**Context.** Our billing assistant calls the Claude API through the `anthropic` Python SDK and is on a 0.x release. A single ticket currently reads "upgrade the SDK", which could mean 1.x or 2.x.

**Relevant platform behavior.** The SDK sends a dated API version, and the date follows the SDK's major number.

| SDK major version | API version sent |
|---|---|
| 1.x | `2023-06-01` |
| 2.x | `2026-10-21` |

The two targets are reached through different migrations. Going from 0.x to 1.x is an SDK upgrade that remains on API version `2023-06-01`. Going to 2.x is carried out as an API version migration to `2026-10-21`.

**Decision.** Split the ticket. The first item ends at 1.x. The second item, 2.x, is planned as its own API version migration.

**Scope of the first item.** Relative to 0.x, version 1.x differs in three ways, and each becomes a task:

1. Long-deprecated surface has been removed, so we find and replace any use of it.
2. The HTTP layer is `httpx2` where it used to be `httpx`, so we review code that depends on that layer.
3. Python 3.10 is the new minimum, so we check our declared Python floor.

**Reference of record.** For the 0.x to 1.x item, `MIGRATION.md` in the SDK repository is the authoritative change list. If a checklist of ours, or any other guide, says something different, we follow `MIGRATION.md` and record the discrepancy in the upgrade report.